**There's a `CMA_RISK_DETECTION__SERVE` line in the `.env` of our Docker Compose stack, and the console has no risk detection. Do I edit the value?**

Delete the whole line instead. On a self-hosted Claude Managed Agents server that runs on Docker Compose, the fix is to remove `CMA_RISK_DETECTION__SERVE` from `.env` and then follow the Docker Compose restart step.

Check two related causes while you're there. Open the settings file: if `risk_detection.serve` is `false`, remove the setting and apply the change. Also confirm which release the server runs. A release that doesn't include risk detection can't show it in the console, and the remedy in that case is to upgrade the server to one that does.